Attestation storage in claude.ai Security posture works per control: Anthropic keeps the control's latest attestation, a person's recorded statement of how the organization stands on it, together with any comment saved alongside. This storage happens even for organizations that use customer-managed encryption keys, zero data retention for Claude Code, or a HIPAA-ready Enterprise plan.